**Q: We're on Claude Enterprise and I'd like my developers to try Anthropic's vulnerability scanner. Who on our side has to switch it on, and where do they do it?**

An admin does it, in the admin console. The product is called Claude Security, and Anthropic announced on April 30, 2026, that its public beta is open to all Claude Enterprise customers, which includes your organization. If you aren't an admin yourself, ask one to turn it on there. Claude Security scans codebases for vulnerabilities and drafts targeted patches for what it finds, so your developers get a proposed fix to review along with each finding.